**Salesforce Government Cloud and Claude Desktop**

Salesforce Government Cloud adds a check that comes ahead of the Claude Desktop Salesforce setup. An admin whose Salesforce org runs on Government Cloud should ask Salesforce whether its hosted MCP servers are available there, and should do so before starting any setup step. Claude Desktop's Salesforce connection is built from Salesforce's plugin and Salesforce's hosted MCP server, so the availability of that server matters to the setup.